**Case study: a weekly market-research agent on Claude Managed Agents**

A two-person team runs a research agent every Monday on Claude Managed Agents, Anthropic's fully managed harness for running Claude as an autonomous agent. The agent reaches an MCP server through an OAuth credential and keeps notes between runs. Four releases from April and May 2026 shaped the design.

**Notes between runs.** Memory reached beta on April 23, 2026, under `managed-agents-2026-04-01`, the standard header that the team already sent. When the team later considered multiagent orchestration and Outcomes, both in beta since May 6, 2026, the same header applied.

**The MCP credential.** The team stores an `mcp_oauth` credential in a vault. Background refresh for vault credentials of that type became supported on May 6, 2026.

**Following each run.** Webhooks also arrived on May 6, 2026, with event types that included session and vault lifecycle events, and the team subscribed to them. That release added filtering and sorting options as well. To review a Monday run, the team filters sessions by status and narrows events by type or creation time.

**Cleaning up the notes.** After several weeks, the memory store held repeated entries about the same competitor and an outdated price list. Dreams, released as a research preview on May 6, 2026, address this situation. A dream takes the existing memory store and past session transcripts as input. Its product is an output memory store in which duplicates are merged, stale entries are replaced, and new insights are surfaced. Two extra steps came first: the team had to request access, and Dreams endpoints were gated by their own header, `dreaming-2026-04-21`.